**Q: I assumed the Cookbook's tag-extraction helper trims whitespace automatically, but my matches from Claude's reply have newlines around them. Is it broken?**

It's working as written: trimming is off unless you ask for it. In the Claude Cookbook recipe "Prompting Claude for JSON mode" (March 3, 2024), the Python helper `extract_between_tags` has an optional `strip` parameter whose default is `False`:

```python
import re

def extract_between_tags(tag: str, string: str, strip: bool = False) -> list[str]:
    ext_list = re.findall(f"<{tag}>(.+?)</{tag}>", string, re.DOTALL)
    if strip:
        ext_list = [e.strip() for e in ext_list]
    return ext_list

matches = extract_between_tags("athlete_name", message, strip=True)
```

With `strip=True`, `.strip()` runs on each extracted match before the list is returned. Here `message` is Claude's reply text. The recipe's own calls leave `strip` at its default and hand the matches directly to `json.loads`.